**Briefing: reading a report from the portfolio-monitoring skill**

*What produced it.* The portfolio-monitoring skill belongs to the valuation-reviewer agent plugin in Anthropic's GitHub repository anthropics/financial-services. Its purpose is to measure a portfolio company against plan: monthly or quarterly financial packages go in, and key performance indicators (KPIs), flagged budget variances and summary dashboards come out.

*What the summary contains.* The skill calls for five parts in order. First comes a single paragraph on the pattern "Company X is tracking [ahead/behind/on] plan...". Second is a KPI table comparing actual, budget and prior period. Third are the red and yellow flags with context. Fourth is covenant compliance status, if applicable, and fifth is a set of questions for management.

*What the colours mean.* A Red item needs immediate attention, because it is either more than 15% below plan or carries a risk of breaching a covenant, a condition in the company's credit agreement. A Yellow item sits 5-15% below plan and is flagged for discussion. A Green item is within 5% of plan.

*When trends appear.* Trend analysis depends on having more than one period of data. Given multiple periods, Claude is instructed to chart revenue, EBITDA (earnings before interest, taxes, depreciation and amortization) and cash over time, to describe the trends as accelerating, decelerating or stable, and to compare performance with the underwriting case.

*What style to expect.* The skill specifies board-ready output that is concise and factual, with no fluff. The repository's README states that every output is staged for human sign-off.